Lucía keeps her shop's price list in a CSV file on a Windows laptop. She has it open in a spreadsheet program to watch the numbers while she asks Claude Code to raise the prices in one category. The edit doesn't land, and she sees `EBUSY: Windows couldn't save the file`.

Recovery from this Claude Code message takes two steps, in order. First, close any program that has the file open. For Lucía that means the spreadsheet window, along with a text editor where she had peeked at the same file earlier. Second, ask Claude to edit the file again, since the save didn't go through the first time. She closes both programs and types, "I've closed the file everywhere, so please make that price change again."